An electrician with six employees looks at an overtime total and can't tell how it was reached. He never told Claude how his shop counts overtime, so some default must have been used.

The payroll-prep skill in Anthropic's Small Business plugin requires Claude to disclose that default. Whenever a rule is assumed and not stated by the owner, Claude must say which one was applied. The skill's example wording is "applied weekly overtime, no daily rule on file."

The reason given is practical: an owner who sees the assumption can correct it in five seconds, and an owner who sees only a total cannot. The electrician should therefore find the assumed rule named alongside the result. If his shop pays daily overtime, he can say so, and under the skill's overtime rules the owner's rule wins.